Spend limits on Claude Enterprise plans form a hierarchy of three levels, each set by the Primary Owner or an Owner. The organization level covers the entire org, group controls cover groups with role-based access controls (RBAC), and the individual level covers a specific user. Limits cascade, so a user can never exceed the org-level limit. Admins should implement limits at all three levels and take care with the organization level, because all accounts lose access to Claude Enterprise once it is hit.